At 6am a utilities analyst finds that nothing important has happened to any of his stocks, and he feels pressure to fill a page anyway. The morning-note skill, in the earnings-reviewer plugin of Anthropic's anthropics/financial-services repository, treats "no news" as a valid morning note. It suggests the wording "nothing material overnight, maintaining positioning", which reports the quiet night and the unchanged stance in one line. The hour matters too. The skill tells Claude to time-stamp its takes, and its example matches his case: a note written at 6am should mention that pre-market may change by the open. His note can therefore be brief, carry the time at which the view was formed, and warn readers that conditions could shift before trading begins.